**Did Anthropic accept the tunnel's connect token?**

An engineer who has just installed a Claude Enterprise MCP tunnel with the Helm chart can find out from the logs whether the connect token was accepted. Both commands below select the pods labeled `app.kubernetes.io/component=gateway` in the `mcp-tunnel` namespace:

```bash
kubectl -n mcp-tunnel get pods -l app.kubernetes.io/component=gateway
kubectl -n mcp-tunnel logs -l app.kubernetes.io/component=gateway -c tunnel-client --prefix --tail=-1 |
  grep -E "relay authenticated|at capacity"
```

Acceptance of the token by Anthropic shows up in the log of the `tunnel-client` container, as a line that contains `relay authenticated`.